A type checker such as `pyright` or `mypy` may report a `temperature` key in a batch request as invalid while the program still runs and sends the value. This happens in the `anthropic` Python SDK 1.x, where `temperature`, `top_p` and `top_k` were removed from the TypedDict for the per-request `params` of `messages.batches.create()` but continue to be forwarded at runtime. If the code depends on the setting, uses API version `2023-06-01` and pins a model that accepts it, the key simply stays where it is in `params`.